**Whether members can switch to Auto mode in Claude for Government**

Switching to Auto mode in Claude Desktop or Claude Code is **Blocked** by default for members of a Claude for Government agency, and an administrator decides whether to change that. Whatever value is chosen takes effect only after the agency's **Config** page has the **Claude Code** section. The control shares the mode's name, **Auto mode**, and is listed in the Integrations category of the admin portal.